A help desk product sorts thousands of short tickets into categories each day. After the developer switched from asking for JSON in the prompt to sending a schema, the input token count per ticket came out slightly above what the ticket text seemed to explain. He suspects a bug in his logging.

The increase is expected with structured outputs on the Claude API, the feature that makes responses follow a schema. Claude automatically receives an additional system prompt that explains the output format. The developer doesn't write that prompt. It raises the input token count slightly, and it costs tokens like any other system prompt.

For budgeting, he treats those tokens as part of the cost of a request that sets `output_config.format`. Token counting works with structured outputs and counts tokens without compiling the schema, so it is available while he revises his estimates.